Self-service access to the Compliance API is open to two kinds of organization: Claude Enterprise organizations, and standalone Claude Console organizations that are eligible. Setting it up takes a specific role, which depends on where the work is done. In the Claude Console, the person must be an organization admin. In claude.ai, the primary owner or an organization owner qualifies. At admin.claude.com, the role needed is parent organization owner.